A trivia-night company runs its question-writing agent on two deployments, one on the Claude API and one on another model provider. Both were rolled back to 0.16.x. Older sessions now fail on every turn in both, yet the messages read differently, and the developer suspects two separate bugs.

It is one condition. Self-hosted Claude Managed Agents 0.16.x and earlier can't always continue a session that a newer release served, and one result is `model_request_failed_error` on every turn. Its wording depends on the provider:

- On the Claude API: `The block is bound to a different conversation`
- On other providers: `the model request failed with status 400`

With either wording, the developer starts a new session for now, and the earlier session can continue after the next upgrade. A session that fails with `unknown_error` is different, because it has ended and can't continue.